A newspaper's headline-suggestion worker on an Azure VM Scale Set is nearly wired up. Anthropic already has a record of the paper's Microsoft Entra tenant, and a service account exists. What remains is saying "this one worker may act as that account in this workspace."

A federation rule in Workload Identity Federation expresses that. For a managed identity with v2.0 tokens, entered in the Claude Console wizard or sent to the Admin API:

```json
{
  "name": "azure-inference-worker",
  "issuer_id": "fdis_...",
  "match": {
    "audience": "<APP_ID>",
    "claims": { "oid": "<object ID>", "tid": "<TENANT_ID>" }
  },
  "target": { "type": "service_account", "service_account_id": "svac_..." },
  "workspace_id": "wrkspc_...",
  "oauth_scope": "workspace:developer",
  "token_lifetime_seconds": 600
}
```

`issuer_id` points at the federation issuer, and `match` checks the audience app registration's client ID, the identity's object ID and the tenant. `token_lifetime_seconds` applies to the returned Anthropic access token.